`client.Beta.Sessions.Events.NewToolRunner` creates the session tool runner, which executes allowed custom tool calls for a Claude Managed Agents session in the Go SDK. It takes a context, the session ID and an `anthropic.SessionToolRunnerOptions` value whose `Tools` field is a `[]anthropic.BetaTool`. The call returns the runner, and `defer runner.Close()` follows. Below, `runCtx` is a cancellable context and `runTests` is a custom tool.

```go
runner := client.Beta.Sessions.Events.NewToolRunner(runCtx, session.ID, anthropic.SessionToolRunnerOptions{
    Tools: []anthropic.BetaTool{runTests},
})
defer runner.Close()
```